**Q: We're a Salesforce shop. Which fields does the `crm-autopilot` cleanup look at for us, and how does it read them?**

On Salesforce, the deal cleanup checks of `crm-autopilot`, a skill in Anthropic's small-business plugin, read fields on the `Opportunity` object. They do so through the discover → describe → dispatch_readonly flow described in the skill's `salesforce-fields.md` file.

| Check | Salesforce field |
|---|---|
| Last activity | `LastActivityDate` |
| Next step | `NextStep` |
| Stage | `StageName` |
| Close date | `CloseDate` |
| Amount | `Amount` |

A null `LastActivityDate` means nothing was ever logged. Two of these fields, `StageName` and `Amount`, are flag only: the checklist has Claude point out a discrepancy in them, and they are never written.